Rosa hears other Claude admins discussing a notice about letting staff skip confirmations when Claude sends mail. Her organization, which has enabled HIPAA, shows no such message, and she suspects something is broken.

Nothing is missing. The notice concerns the write tools of Claude's Microsoft 365 connector on Team and Enterprise plans, where some tools are blocked by default and a limit stops users from choosing Always allow (use without asking) for 11 Outlook, Calendar, and Teams tools. Those default blocks and limits are due to change on or after December 9, 2026. Organizations that have enabled HIPAA aren't part of these changes. They get no notice, and neither setting a tool to Always allow nor adding the connector for the first time ends the limit, so Rosa's colleagues continue confirming each use of those tools.